Noor, Owner of a film production company's Claude Enterprise organization, uploaded a budgeting plugin that accidentally included an internal notes file. She wants the file gone from every past version, which a new upload can't achieve because all versions are kept. If it had held a password or key, she would change that first.

For a plugin the organization uploaded, on Team or Enterprise, she replaces it in Claude's **Organization settings**:

1. On the **Inventory** tab of **Plugins & skills**, or the **Plugins** page, delete the plugin from the menu at the end of its row.
2. Upload the fixed plugin.
3. Set its availability again, including any group settings.

Until step 3 is done, the plugin uses the marketplace's **Default access**. An outer plugin whose folder contains or contained it needs replacing afterward too.